Priya maintains an internal dashboard that shows how her company's Anthropic organization is configured. One panel is still blank, and she wants a request that reads the current values for it without changing anything.

The Claude API endpoint for this is called Get Compliance Settings. It retrieves the Compliance Settings of your organization, and it is a GET request to this path:

```
GET /v1/organizations/compliance_settings
```

The method matters here. The same path also accepts POST, which is a different operation, Update Compliance Settings. Since Priya's dashboard only displays information, she wires the panel to send GET to `/v1/organizations/compliance_settings`. With that method, the call is the retrieval operation in the Claude API rather than the update.